**"Disconnect" for Claude connectors**

"Disconnect" removes the link between Claude and a service that was connected through a connector. All connected services are listed in the Connectors section, and selecting one lets a user review its permissions or disconnect it. The option appears on the connector's page or in its three-dot menu. Disconnecting a service from Claude doesn't delete the user's account with that service.